Jonas just set up a new Windows laptop for data analysis work and never installed Git Bash. He copied over the Claude Code hook that records each shell command Claude is about to run, but the log file stays empty all day and he starts hunting for typos in the script.

The matcher is the problem. His `PreToolUse` hook, which runs before a tool call is processed, matches only the tool name `Bash`. On Windows without Git Bash, Claude Code enables the PowerShell tool automatically and doesn't register the Bash tool at all, so a hook matching only `Bash` never fires there.

Changing the matcher to `Bash|PowerShell` covers this laptop as well as machines that have the Bash tool. The PowerShell tool's input fields match Bash's, with the command string in `tool_input.command`.